**When I block one of my agent's tool calls, can I tell it why? I'm new to Claude Managed Agents, and I'd like to point the agent somewhere better instead of giving it a bare "no".**

Yes. A rejection in Managed Agents is a `user.tool_confirmation` event with `"result": "deny"`, and it accepts an optional `deny_message`. That text is delivered to the agent as the result of the rejected tool call, which gives the agent something to adjust its approach on.

```json
{ "type": "user.tool_confirmation", "tool_use_id": "sevt_def456", "result": "deny", "deny_message": "Read .env.example instead" }
```

Here the message names a different file to read. `tool_use_id` holds the ID of the event that was waiting for your approval.